**"This thread's earlier session can't continue here" in Slack**

Someone who mentions `@Claude` and reads "This channel is now shared with another organization through Slack Connect, so this thread's earlier session can't continue here" is posting in a thread Claude joined before the share took place. Once Claude is turned on for Slack Connect channels, the fix is to open a fresh thread and ask there. The notice comes from Claude Tag, which won't continue threads that predate a channel becoming a Slack Connect channel shared with another company.